Olga Pirog of IG Group said that what differentiated Anthropic was its commitment to "coming on the journey" during IG Group's Claude implementation. Anthropic's teams, in her account, showed strong problem-solving, including navigating difficult conversations with stakeholders and complex approval processes. She also stated in Anthropic's case study that "Anthropic is the only generative AI company that delivered on time, all the time."